**File endpoints in the Claude API beta**

The `/v1/files` path in the Claude API beta carries five endpoints. Upload File is a POST to the collection and List Files is a GET on it. The other three address one file by its `file_id`: Get File Metadata uses GET, Delete File uses DELETE, and Download File uses GET with `/content` appended.

```
POST   /v1/files
GET    /v1/files
GET    /v1/files/{file_id}
GET    /v1/files/{file_id}/content
DELETE /v1/files/{file_id}
```